**An empty workspace and the Managed Agents MCP server**

A workspace without any Claude Managed Agents needs some before the TypeScript MCP server has anything to drive. The fix is to run `./agents/setup.sh` in a neighbouring quickstart of anthropics/claude-quickstarts, `../slack` or `../chat-sdk` for example. This step exists because `managed-agents/mcp-server-typescript` works only with agents that already exist, which is why its folder contains neither an `agents/` directory nor a `setup.sh`. What it does create is a single environment for sessions to boot from, described in `environment.yaml`.